Cover thumbnails in a comic-book archive's chat are right for the first question and wrong from the second onward. The code restarts its count at zero each time the lookup tool returns a new batch of issue summaries.

Those summaries go to Claude as `search_result` blocks in the Messages API, and each `search_result_location` citation names its target through `search_result_index`. That number is 0-based and runs across the whole request, covering all messages and tool results in order of appearance. The second search result anywhere in the request is cited as `search_result_index: 1`. The fix is one flat list, shown here in Python for messages stored as dicts:

```python
found = []
for m in messages:
    if isinstance(m["content"], list):
        for b in m["content"]:
            if b["type"] == "search_result":
                found.append(b)
            elif b["type"] == "tool_result" and isinstance(b["content"], list):
                found += [x for x in b["content"] if x["type"] == "search_result"]

cited = found[citation["search_result_index"]]
```